**Surely Kindora's Justin Steele was a professional software developer before he built the product?**

He wasn't. Steele, co-founder of the nonprofit fundraising tool Kindora, has a background in chemical engineering and philanthropy rather than software development. He holds a chemical engineering degree, but he had never built web applications before he started coding with AI tools a few years before Anthropic's case study. The case study says that Claude Code closed that gap. It reports that since December, Steele had handled all of Kindora's development himself through Claude Code, shipping the product's full feature set based directly on what users ask for.